Claude Pro sign-up on Claude for Android begins with three actions. The user opens the app, opens the side menu, and taps the gear at the bottom. That control may show the user's initials or photo in place of a gear. Tapping it leads to Settings, where the cards for upgrading to Claude Pro appear.